Pool-maintenance crews ask a Claude API assistant about chemical dosing, and each request carries a thick operations manual. The developer's plan is to let the model fetch chapters through a lookup tool, expecting the shorter prompt to mean a smaller bill. A smaller prefix is not automatically a cheaper task on the Claude API, because the model may spend discovery turns retrieving what it used to read inline. On the workload in Anthropic's cookbook, wrapping the manual in a tool matched the cost of the configuration with explicit cache breakpoints and lost accuracy. A document in the cached prefix is cheap, so the move should be skipped when most calls consult most of the manual anyway. The developer should run both versions against the project's eval, compare cost per completed task and accuracy, and then keep or revert.